**`identityTokenProvider`, `IdentityTokenProvider`, `identityProvider`: which SDK is which**

`identityTokenProvider` is the TypeScript name, `IdentityTokenProvider` the C# name and `identityProvider` the PHP name for one thing: the Anthropic SDK option that receives the Okta token in Workload Identity Federation to the Claude API. Python spells it `identity_token_provider`. The remaining three SDKs differ more. Go uses `option.WithFederationTokenProvider()`, Java uses `IdentityTokenConfig`, and Rust uses `.identity_token()`.